**What a service account is in the Claude API**

*I keep seeing "service account" in the Claude API's organization endpoints, and I pictured it as a bundle of permissions. Is that where authorization is defined?*

That picture puts authorization in the wrong place. A service account, represented by the `BetaServiceAccount` object in the beta organization endpoints, is a named non-human identity within the caller's organization, such as one called `ci-deploy-bot`. It is a pure identity: a name plus an organization. Authorization lives on whatever references the account, namely federation rules.

Those references matter when you retire an account. The Archive Service Account endpoint returns HTTP 400 while any live (non-archived) federation rule still targets it.